Leaving an attached Claude Code background session can lead to two places, the shell or the list of sessions in the research-preview agent view. As of v2.1.198, `Ctrl+Z` was the key that went back to the shell. The `←` key and the `/exit` command, which had exited to the shell in earlier versions, went to agent view. This applied inside a session opened with `claude attach <id>`.